A garden center owner has only a few minutes between customers to decide on this month's reorder of pots and soil, and he doesn't want to rebuild a spreadsheet to trust it. The `restock` skill in Anthropic's Small Business plugin puts a checkpoint, the buy-list gate, ahead of any paperwork. It tells Claude to show the total dollars and the count of items about to stock out before anything is drafted. Every line on the list carries its velocity (rate of sale), days of cover, lead time, quantity and cost. With those figures in front of him, he can approve the list, trim it, or change quantities. The skill's stated aim is that the decision "takes a minute instead of a rebuild."